A trade journalist covering marketing technology needs an executive's own words on what AI changes for nontechnical users, such as designers and campaign planners. Anthropic's case study on Wedia Group, a European provider of digital asset management (DAM) solutions that uses Claude, closes with such a statement.

Olivier Grenet, CTO and co-founder of Wedia, said: "Claude lets clients do in seconds what used to take hours. It puts AI power in creatives' and marketers' hands through an intuitive experience they can trust." He added, "We are just beginning to unlock this incredible toolbox for the future of DAM with Claude."

The comparison of seconds and hours is Grenet's characterization, so the journalist prints it as a quotation with his name and title.